**Validation patterns in plugin-dev's command-development skill**

The command-development skill in the plugin-dev plugin states that "Commands should validate inputs and resources before processing." The commands in question are Claude Code slash commands, Markdown files containing a prompt for Claude to execute. The skill gives four validation patterns: argument validation, file existence checks, plugin resource validation and error handling. Each is shown as an example command that runs an inline bash step and then tells Claude what to do depending on the result.